**I assumed every Zoom Contact Center channel on iOS is identified by an entry ID, so chat, video and scheduled callback all take `entryId`. Is that right?**

That holds for two of the three. In the Contact Center iOS patterns of the Zoom plugin in Anthropic's knowledge-work-plugins repository, each channel is configured with a `ZoomCCItem()` whose `sdkType` is `.chat`, `.video` or `.scheduledCallback`. Chat and video items set `entryId`, but the scheduled callback item sets `apiKey` instead:

```swift
let item = ZoomCCItem()
item.sdkType = .video
item.entryId = videoEntryId
```

```swift
let item = ZoomCCItem()
item.sdkType = .scheduledCallback
item.apiKey = callbackApiKey
```

The chat version looks like the video one, with `.chat` as the type and `chatEntryId` as the value of `entryId`.